**List Connector Requests and recent changes**

List Connector Requests (`GET /v1/organizations/connector_requests`), a read in the Claude API's Connectors API, may not show a recent change right away. This covers a recent decision on a Connector Request, the record that gathers members' requests for one connector in claude.ai's directory, and a recent block change. The delay can occur whether the change was made through the Connectors API or in claude.ai. The Connectors API is in beta for Claude Enterprise organizations only.